**Testing /nda-first-review after you save it**

`/nda-first-review` is the command that runs a Claude skill saved from your own NDA review, and it should be tested once. Start a new chat in the NDA playbook project, which holds your playbook files and instructions. Attach the same NDA you reviewed originally, type `/nda-first-review`, and compare the two reviews. For each later NDA, follow the same routine with the new draft attached.